**How to start a buyer list with the Investment Banking plugin**

These steps use the buyer-list skill from Anthropic's anthropics/financial-services repository on GitHub, which lists potential acquirers for a company being sold.

**1. Load the plugin.** Its README gives this command:

```bash
claude --plugin-dir /path/to/investment-banking
```

**2. Invoke the skill.** Run `/buyer-list [company]` for a strategic and financial buyer universe. The skill also triggers on the phrases "who would buy this", "potential acquirers", "strategic buyers", "financial sponsors", "buyer universe" and "buyer list".

**3. Describe the target.** The workflow begins by understanding the company for sale. It covers what the company does, its sector and its business model, then revenue, EBITDA and growth profile. It also takes in key assets and capabilities (IP, customer relationships, geographic footprint, team), the expected valuation range, and what the seller prefers regarding strategic versus financial buyers, management continuity and timeline.

**4. Ask the seller about names.** The skill says always to ask whether there are buyers the seller wants included or excluded.

**5. Assess each strategic buyer.** The table has eight columns: Buyer, Sector, Revenue, Strategic Fit, Financial Capacity, M&A Track Record, Likelihood and Priority. Strategic Fit is rated High/Med/Low, M&A Track Record is rated Active/Moderate/None, and Priority is rated A/B/C.

**6. Keep the list focused and current.** The skill puts quality over quantity and holds that 30-40 well-researched buyers beat a list of 200 names. As the sale process progresses, update the list and move buyers between tiers, the skill's priority groups, based on feedback.